"Loading level three" shows up in the console of a video-game testing agent, but the paragraph explaining why it will replay a boss fight never does. The developer, who prints only `text` blocks from Claude Opus 5.6, suspects a flaky logger.

Length decides where Claude Opus 5.6 puts text between tool calls. Anything longer than a sentence or two counts as a progress update, and a progress update arrives in a `thinking` block. Those blocks are empty by default, so the paragraph has no visible text. A brief remark like the loading note still comes back in a `text` block.

To see a summary of the longer notes, set the `display` field of `thinking` to `"updates"` (beta, with the `thinking-display-updates-2026-08-18` header) or `"summarized"`. Then print each non-empty `thinking` block along with the `text` blocks, in order.